**A data migration tool that stalls the conversation**

Your own migration tool runs for several minutes, and the agent has nothing to show until it returns. The Claude API offers a way around the gap: reply to Claude's call immediately, then deliver the tool's result once it exists. That feature is called async tools. Check three things first: the model has to support it, the tool loop has to be your own, and any SDK or CLI that sends the requests should be the latest version. Review the other features you use too, since some are restricted or unavailable alongside it.